Thinking titles, enabled with the `display` setting below, change what Claude Opus 5.6 sends about its reasoning.

```text
display: "titles"
```

The model can then stream short titles, each saying what it is working on, and an application can display them as a sign of progress. A request that asks for titles gets them in place of the thinking summary, so the two don't arrive together. The feature is in beta, and it covers Claude 4 and later models.